**Q: I assumed Code in Claude Desktop on 3P was opt-in, so I never enabled it. Why do all of our users see it?**

That assumption is backwards. In Claude Desktop on third-party (3P), Code, the embedded Claude Code interface, is on by default, so it appears without an administrator enabling anything.

If some devices shouldn't have it, turn off Code in the configuration that you deploy to those devices, in the place where they get their configuration. Deciding who gets Code is the first setup step. After that, you set the limits for sessions on the devices that keep it: folders, network, tools and permission modes.